Wen's Claude Code plugin for a design studio will connect to three outside services, and she is deciding whether their settings belong in the plugin's main configuration file or somewhere separate.

A plugin can bundle Model Context Protocol (MCP) servers, which expose external services as tools, in two ways. One is a dedicated `.mcp.json` file created at the plugin root. The other is an inline `mcpServers` field added to `plugin.json`.

The plugin-dev toolkit's mcp-integration skill marks `.mcp.json` as the recommended method. It credits that file with clear separation of concerns, easier maintenance and a better fit for multiple servers. With three servers, Wen creates `.mcp.json` at the root of her plugin. The inline method has its own benefits in the skill's account: it keeps a single configuration file, and it is good for simple single-server plugins.